**What a Claude Code start in WSL triggers**

Every start of Claude Code inside WSL (Windows Subsystem for Linux) for a Claude Desktop Code session brings a fresh question from Claude Desktop: are the organization's policy values applied here? The question isn't limited to the first launch; it returns whenever Claude Code starts there. That recurring question is the WSL policy status check, available when Claude Desktop is at version 18.19841.0 or later.